**Two marked replies in one turn**

Seeing more than one reply frame in a single Claude Code turn tagged with a message identifier is expected on TypeScript Agent SDK v0.3.265 and newer. When the turn stops answering one message and begins answering another, the next reply is tagged again so the application can attach output to the newly answered message. The tag is the `user_message_uuid` field, which echoes the `uuid` set on the sent message. Versions before v0.3.265 tagged a single reply frame per turn and did not mark the switch on a later reply.